# Triage guide: routing automation requests to the right Claude Sonnet 5 tool

An internal platform team receives requests to automate work with Claude Sonnet 5. These four tickets show how to answer the common ones.

**Ticket 1: "Collect order statuses from a supplier's web portal."** The whole task happens inside webpages, which is the purpose of the browser use tool. Claude Sonnet 5 supports it as `browser_toolset_20260801`, in addition to computer use.

**Ticket 2: "Our config names `computer_20251124`. Will it work on this model?"** Yes. Computer use, where the model works from images of a screen, is supported on Claude Sonnet 5 through that tool version. It is also supported through the toolset `computer_toolset_20260801`. Those are the two supported routes.

**Ticket 3: "Our computer use job is large and the budget is very tight."** Reduce the image size. For particularly cost-sensitive workloads on Claude Sonnet 5, 720p and 1366×768 cost less and still deliver strong performance.

**Ticket 4: "Just tell us the best settings for computer use."** The ideal settings depend on the use case, so the requesting team should run its own tests on its own tasks. Effort belongs in those tests. It is the parameter that balances intelligence against token spend, and trying different effort settings can help tune the behavior of Claude Sonnet 5.

Tickets 3 and 4 often arrive together. A team with both concerns can include 720p and 1366×768 among the settings that it tests.